A line starting with "usage:" is the sign that the bookkeeping script works, and it is looked for in a single argument-free run ahead of Setup. A message from Python that it cannot open the file points to a bad path, so the fallback locations are tried again and the run repeated. If ledger.py turns up nowhere, the user hears that the plugin's files are not where expected and should reinstall from `/plugin`. This check opens `/math-proof:siege` in Claude Code's math-proof plugin.